The **Smart Reports delegated admin** permission in Claude Enterprise is what allows a delegate, a non-admin member given an assigned scope, to use smart reports on how the organization uses Claude. Once a former delegate no longer holds this permission, they can't open smart reports at all, and that includes the reports they ran themselves. Any reports they had already downloaded aren't affected by losing the permission.